"How long until we need more credits?" a procurement officer asks Hal, a tenant administrator for Claude for Government. Hal has been dividing the balance by last month's spend in a spreadsheet, which ignores expiry dates.

The credit panel in the **Self-managed tiers** view of the Analytics page includes a runway estimate, which tells roughly how many days of credits remain at the account's 7-day pace. That pace is the average daily spend of all the account's active organizations combined over the trailing 7 days, so it is not limited to one organization's spending. The estimate takes into account any upcoming expiry that the panel shows.

If the runway reads "until your credits expire," the remaining credits will expire before they are all spent. Besides tenant administrators, organizations that manage their billing account or are alone on it see the panel.